**Questions to ask before adding Finance Toolkit to Claude**

*What is Finance Toolkit?*
It is a plugin in the Claude marketplace. By its listing's account, an AI assistant that uses it can reach 200+ financial metrics.

*Are the metrics copied from another service?*
The listing says that they are not pulled from third-party endpoints. It describes them as calculated transparently from raw financial statements.

*How often does a user sign in, and is the key kept?*
One authentication through OAuth, a standard for authorizing access between applications, is what the listing describes. On the API key, the credential that the plugin requires for Financial Modeling Prep data, its wording is "no key is stored on the server."

*Which tools come with it?*
Finance Toolkit lists 24 tools, the named functions that an assistant can call. Three have names that begin with "search": `search_categories`, `search_by_category` and `search_metrics`. The other 21, in alphabetical order, are `breadth`, `discovery`, `efficiency`, `environment`, `fixed_income`, `government`, `jobs`, `liquidity`, `macroeconomics`, `market_data`, `models`, `momentum`, `options`, `overlap`, `performance`, `profitability`, `rates`, `risk`, `solvency`, `valuation` and `volatility`.

*How can someone check whether a topic is named in the tool list?*
Scanning the names is a quick first test. An analyst interested in bonds and interest rates will see `fixed_income` and `rates`, while one studying company accounts will see `liquidity`, `solvency`, `profitability`, `efficiency` and `valuation`.